**Q: How do I swap models in the knowledge-wiki quickstart, either everywhere or for one stage only?**

Use environment variables. In the knowledge-wiki quickstart (anthropics/claude-quickstarts), `COOKBOOK_MODEL` sets the model for every stage, and five other variables override one stage each:

| Variable | Stage it overrides |
|---|---|
| `COOKBOOK_BUILD_MODEL` | extractors, resolver |
| `COOKBOOK_CONSOLIDATE_MODEL` | analyzers, organizer |
| `COOKBOOK_QUERY_MODEL` | analysts |
| `COOKBOOK_LEAD_MODEL` | the lead agent |
| `COOKBOOK_BASELINE_MODEL` | the baseline in the notebook's "What it costs" section |

To move only the analysts from their default `claude-haiku-5-5` to `claude-sonnet-5-5`, for example:

```bash
export COOKBOOK_QUERY_MODEL=claude-sonnet-5-5
```